The batch-size rule in the law-student `cold-start-interview` skill (anthropics/claude-for-legal) caps each of Claude's turns at 2-3 answerable prompts, and subparts count toward the cap. In the skill's words, "One question with 5 subparts is 5 questions." The test is whether the user can answer without scrolling: questions that don't fit on one screen are too many. Structured tap-through questions are preferred where possible.